BannerWise, the enterprise AI platform that Banner Health built on Claude, is updated through monthly releases. Features that Banner has added in these iterations include Bedrock Knowledge Bases, document upload capabilities, a prompt library and a prompt improver. According to Anthropic's case study, all of them are designed to let users apply the tool to new applications in hours rather than weeks.